Pages that collect many impressions but have a low click-through rate (CTR) can be put in priority order using Search Console data, and so can pairs made of a query and a page. Prioritizing those cases and drafting testable improvements to titles or snippets is the task that the Google Search Console – Automations.app plugin in the Claude marketplace assigns to its `gsc-ctr-opportunities` skill.